Anthropic's customer support solutions page, at claude.com/solutions/customer-support, presents Claude as a way to "Build AI support agents with a more human touch." Anthropic attributes two qualities to Claude there: enhanced reasoning and a human-like tone. With those, the company says, Claude draws on a business's internal knowledge and takes relevant action across that business's systems and tools.